**Effort set mid-conversation, then compacted. What level do later turns use?**

They fall back to the request-level setting. A `role: "system"` message can set a per-message effort level partway through a conversation on the Claude API. When on-demand compaction (beta, header `compact-2026-09-04`) summarizes a range that includes that message, the `compaction` block replacing the range doesn't carry the level forward.

From that point, turns run at the request's top-level `output_config.effort`. If you haven't set that field, they run at the model's default effort. The fallback lasts until a later message sets a level. To get the earlier level back, state it again in a `role: "system"` message right after your next new `user` turn.